A consultant named Tomás sets up Office tools for two clients in the same week. One client is getting the assistant for the first time, and the other already has it and needs new settings. He wonders whether the two files need different handling.

They do, in one place. He uses `/claude-for-msft-365-install:manifest`, the command in Anthropic's `claude-for-msft-365-install` plugin that generates the Claude Office add-in's manifest XML. After the script writes `manifest.xml`, the command tells Claude to ask whether the file replaces an existing deployment.

For the returning client the answer is yes, so the fourth segment of `<Version>` has to be bumped past the last value that client deployed. Microsoft 365 Admin Center caches by `<Id>` plus `<Version>` and silently ignores a re-upload with the same version. For the new client, a first deployment can keep the template's version unchanged.